**Q: I turned the memory tools off on my `anthropic_beta_bedrock_agent` by setting `enabled = false` in the memory toolset's `default_config`. If I delete that line, they switch back on, right?**

No, deleting the line does not switch them back on. In the Anthropic Terraform provider's `anthropic_beta_bedrock_agent` resource (a Managed Agents agent on Amazon Bedrock), `tools.memory_toolset_20261030.default_config.enabled` sets whether the memory tools are enabled and available to Claude by default. It defaults to true if not specified, but removing it from the configuration keeps the current value, which in your case is false. One caution applies afterward: editing or moving the list entry can reset the value. To turn the tools on again, state it explicitly:

```terraform
tools = [{
  memory_toolset_20261030 = { default_config = { enabled = true } }
}]
```